**Can the admin console use the Claude API as the provider?**

*We already use the Claude API, so my plan was to select it as the inference provider in the Enterprise Admin Console and manage Claude Desktop that way. I can't find the option. Am I missing a permission?*

No permission is missing. The Claude API isn't available as the inference provider when you manage Claude Desktop 3P with the Enterprise Admin Console; it is a limitation of the console.

The inference provider is the service that receives the app's model requests, so you need a different one. The **Connection** page has base URL fields for a gateway, Bedrock, and Vertex AI, and Claude Platform on AWS is a connection option on Claude Desktop 19.9903.0 or later.